Lydia Hallie's article "Choosing a Claude model and effort level in Claude Code" (July 7, 2026) gives guidance on both settings in its title. For the model, it recommends smaller models for more routine tasks and larger models for more complex or ambiguous ones. For effort, the setting for how much work Claude does on a request, it recommends starting from each model's default level. Any tuning should be a general preference based on the type of work a person does, not a decision made task by task.